**What "Listening..." means in the Claude for M365 chat input**

When the placeholder in the Claude for M365 chat input reads "Listening..." and the microphone button is highlighted, Claude for M365 is ready to take a spoken prompt. A user reaches this state by clicking the microphone icon at the right side of the chat input, which starts dictation. Only the desktop versions of Excel, PowerPoint, Word, and Outlook offer dictation, and the organization needs direct Claude authentication rather than a third-party platform.